**From HTTP status to error code when registering a bucket**

Three statuses other than 400 each map to one endpoint-specific code when a bucket is registered as External Storage through the Claude API. Status 403 goes with `sandbox_egress_restricted`, status 409 with `storage_already_registered`, and status 503 with `authorization_check_unavailable`. Since any method can also return the general HTTP errors, check `error.details.error_code` in the body to confirm which one arrived. The codes belong to Create External Storage, the beta endpoint `POST /v1/organizations/external_storage`, which needs the `efs-2026-10-01` beta header.